A freelance developer has read about models hunting for security bugs and wants to see the whole process once before pointing it at a client's code. Anthropic's guide "Using LLMs to secure source code" (May 27, 2026) says to clone the defending-code-reference-harness repository and run this command in Claude Code:

```
/quickstart
```

It walks through an interactive workflow on a demo target, from threat modeling (deciding what counts as a vulnerability) to scanning to triage (deduplicating and ranking findings). The repository also includes an autonomous harness for scanning. When the developer is ready to fit that harness to a real environment, the repository provides a skill for updating it:

```
/customize
```